Vague MUST and MUST NOT wording and overlooked edge cases tend to show up when an author turns a Model Context Protocol (MCP) proposal into executable checks. An author whose SEP has complex behavioral requirements therefore benefits from writing the conformance scenario during drafting, ahead of review by the Core Maintainers. An author of a small SEP may skip this early step when the effort is not justified. Both choices are allowed under SEP-2484, the Process SEP created on 2026-03-27, where early drafting is only encouraged and the hard requirement arrives at `Final`.